Someone who wants to triage Zendesk tickets, investigate them, update them and report on them from inside Claude can find a plugin for those four jobs in the Claude marketplace. It is called Zendesk MCP Bridge, and its purpose is to carry live Zendesk Support workflows into Claude. Access depends on first enrolling in the Zendesk Bridge Open EAP through Zendesk Admin Center.